Developers working in Go, Rust, Ruby, PHP, Java, C/C++, SQL or shell scripts are covered by Anthropic's list of code files, as are those with Python .py files, JavaScript .js files, TypeScript .ts files or React .jsx and .tsx files. These are examples of a broader claim that Anthropic makes on the Claude product overview page: the code files Claude understands span "pretty much any programming language".